**Q: We stopped using Asana. How do I wipe it from Claude Tag completely, keys and all?**

Go to **Organization settings > Claude Tag**, select the **Claude's connectors** tab under **Claude's access**, and select the Asana connector to open its page. From the menu at the top of that page, select **Remove connector**. This removes the connector together with all of its credentials.

Check for bundles first. If a bundle holds one of the connector's credentials, you have to delete that credential on the bundle's page before removing the connector. The **Access from** table shows which ones are affected: the **Set by** column reads **Here** for a credential added directly and names the bundle for a credential that a bundle holds.